**Our Claude Science counts don't equal the number of conversations**

*I've integrated plenty of APIs, and this smells like duplication. Should I file a bug?*

It is expected behavior in the Compliance API's local session list for Claude Enterprise. Three things make the Claude Science desktop app (`product_surface` value `claude_science`) differ from a count of one record per conversation:

- The app's own background work, such as naming the conversation, can be listed as separate sessions. Newer app versions include the reviewer and delegation tracks in that work.
- Older app versions place some of that work inside the conversation's own transcript, as extra messages.
- A conversation that carries on across certain app updates is listed as two sessions.

A session count for Claude Science can therefore exceed the number of conversations users started.